Drafting a multi-year roadmap, a product manager worries that anything scoped to what AI can do today will look dated at launch. Aaron Dignan, VP of Product & AI at Rocket Money, explained to Anthropic how his team handles this for Rowan, its Claude-based financial assistant. They do not design only for today's models. They assume that even without AGI or ASI (artificial superintelligence), models get 10-20% better over the next couple of years, and then they ask what managing money looks like in that world. The figure is a planning assumption of Rocket Money's. Dignan's own expectation is that in two or three years, the idea of people still picking up their phone and wondering what is happening with their money seems unrealistic. The product manager can borrow the method: fix an assumed improvement, then design for the world it implies.